**Q: My assumption is that the OpusClip people building with Claude Code were developers who happened to sit in sales. Is that fair?**

No. Anthropic's OpusClip case study says that six months before it was written, no one on the company's B2B revenue team had written production code. By the time of the case study, that same ten-person team was using Claude Code to build and maintain three kinds of tools for itself: call intelligence, renewal automation, and customer dashboards. OpusClip, an AI video clipping platform, did have an engineering team that was already using Claude Code, but the revenue team's tools were not handed down from engineering.